**Questions and answers for engineers: building with Claude in Microsoft Foundry**

*What is the release status, and what can a team build?*
Claude has reached general availability in Microsoft Foundry. Anthropic states that customers can build production applications and enterprise agents with Claude there.

*Does a team keep its current Azure setup?*
It does. Work with Claude in Microsoft Foundry uses the Azure authentication, billing and governance that the customer already has in place.

*Which programming languages are supported?*
An SDK, or software development kit, is a library for calling a service from code. Anthropic names SDKs for Python, TypeScript and C#, followed by "and more." Developers deploy Claude through the Azure tools and workflows that they already use.

*Where can inference run, and who operates it?*
Inference, the computation that turns a request into a model's response, can run on Azure infrastructure in a US data zone. Anthropic is the operator. This option is new with general availability.

*What does Anthropic claim about coding ability?*
On its Claude in Microsoft Foundry page, Anthropic writes: "Anthropic’s models are at the forefront of coding, math, and reasoning skills." It goes on to say that Claude can complete complex engineering tasks to solve problems that would typically take a full day of engineering work. Both statements are Anthropic's own, and they refer to its models and to Claude broadly, with no individual model version named.